A head of product at a small software firm has more user comments than his team can read. Before proposing a change, he wants an example of a similar company that turned such comments into things a product team could act on.

Anthropic's Claude Enterprise case study on Sourcegraph, a small code intelligence company, gives one. According to the study, Sourcegraph used Claude for Work to transform community feedback into actionable insights for its product team. The study named three results: community feedback analysis was accelerated, the product team became more responsive to user needs, and competitor sentiment analysis was simplified. The method was to have Claude synthesize and analyze the vast amounts of feedback that Sourcegraph collects, in weekly reports for the product team and in a dashboard comparing user sentiment across competitors.